To build after-the-fact reports, an escape-room company keeps a connection open to each puzzle-design helper and copies every event into its own database. Whenever the process restarts, the record has holes, because a thread's stream doesn't replay earlier events.

Claude Managed Agents (beta) can return the history on request. A session thread holds one agent's activity within a multiagent session, and listing its past events pulls the complete history. With the Python SDK:

```python
for event in client.beta.sessions.threads.events.list(
    thread.id,
    session_id=session.id,
):
    print(f"[{event.type}] {event.processed_at}")
```

Each line shows the event's type and its `processed_at` value, which gives the report its timeline. The streaming call, `client.beta.sessions.threads.events.stream`, is for watching events live. For a report on work already done, the list call fits, and no always-on recorder is required.